**Code review: a Python subagent loop on the Claude API**

The pull request adds a subagent, a small isolated messages loop that runs a lookup and returns a brief finding. `HAIKU` is a Haiku model string and `exec_plus` executes a tool.

```python
def subagent(task, tool_names, *, model=HAIKU, max_turns=3):
    sub_tools = [t for t in TOOLS if t["name"] in tool_names]
    messages = [{"role": "user", "content": task}]
    for turn in range(1, max_turns + 1):
        r = client.messages.create(
            model=model, max_tokens=30, tools=sub_tools, messages=messages,
        )
        messages.append({"role": "assistant", "content": r.content})
        calls = [b for b in r.content if b.type == "tool_use"]
        if not calls:
            return next((b.text for b in r.content if b.type == "text"), "").strip()
        messages.append({"role": "user", "content": [
            {"type": "tool_result", "tool_use_id": tu.id,
             "content": exec_plus(tu.name, tu.input)} for tu in calls
        ]})
    return "(max_turns)"
```

**Approved: loop structure.** Only the named tools are passed, `messages` opens with the task, and the assistant content is appended every turn. Each `tool_result` carries the `tool_use_id` of its call, text is returned once no `tool_use` blocks remain, and `max_turns` bounds the loop.

**Change requested: `max_tokens=30`.** The commit message says this keeps the finding short. It will not, because the model is never told the value. The parameter is a hard per-response ceiling, and a response that reaches it is truncated mid-thought with `stop_reason="max_tokens"`. The Claude Cookbook's version of this function uses `max_tokens=512` and gets brevity from a system prompt:

```python
system="You are a claims sub-adjuster. Use the tools to gather what "
       "you need, then answer the task in one terse line.",
```

**Comment: exploratory calls.** The description also hopes the low ceiling will discourage extra tool calls. Effort is the lever for that: it is how you get shorter thinking blocks and fewer exploratory tool calls from Claude.